A phishing-investigation console is getting a staged rollout of Claude Mythos 5.2 with a rollback switch to Claude Mythos 5. Analysts may be mid-conversation when the switch flips either way, and the developer is considering code that strips old reasoning to avoid errors.

Neither direction calls for that code. Moving forward, from `claude-mythos-5` to `claude-mythos-5-2`, the conversation keeps its earlier reasoning, because Claude Mythos 5.2 reads the `thinking` blocks Claude Mythos 5 wrote.

Rolling back is lossy but doesn't fail. Claude Mythos 5 can't read Claude Mythos 5.2's blocks, so the API drops them and the request succeeds without that reasoning. The console should keep passing thinking blocks back unchanged on every turn, empty ones included. Claude Mythos 5.2 is available only to organizations verified through Anthropic's verification programs.